A tools developer named Ravi wrote a wrapper program that streams messages to Claude Code, grabs the first answer, and closes both pipes to tidy up. The long build that Claude had launched keeps dying halfway.

Ravi's wrapper runs `claude -p` (Claude Code's non-interactive mode) with the `--input-format stream-json` flag. When a program using that flag closes both stdin and stdout, background commands and Monitor watches can stop before they finish or time out. The sign of this is the message `Nothing reads the output any more` on stderr.

The fix is in the wrapper. It should keep reading stdout until the run exits, even after it has the answer it wanted first. Background commands such as the build, and any Monitor watches, are then left to finish.